Priyanka is a data analyst who usually automates chores in whichever language is closest to hand. She plans a helper that fetches records from a service for a plugin, and she asks what language it may use and how it should signal a failure.

The anthropics/claude-tag-plugins repository, home of the plugins that connect @claude to SaaS services, sets three rules for scripts. First, a script must be POSIX `sh` or `bash`, with no dependencies beyond `curl` and `jq`. Second, it must be executable, which is done with `chmod +x`. Third, it must exit `0` on success and `1` on any request or API error, with the error message sent to stderr.

Priyanka writes her helper as a shell script, marks it executable, and makes every failed request or API error print to stderr and end with exit code `1`.